Source code, open source dependencies, cloud infrastructure, container images and bills of materials each get their own kind of scan in one Claude marketplace plugin. The matching scanning types are Static Application Security Testing (SAST), Software Composition Analysis (SCA), Infrastructure as Code (IaC), Container Security and SBOM/AIBOM for Software/AI Bills of Materials. All five are listed as supported by the plugin named Snyk Security.